**`cache_read_input_tokens` as the pass/fail check for caching**

`response.usage.cache_read_input_tokens` counts the tokens that the Claude API served from the prompt cache, which makes it the test of whether caching works. Watch it over repeated requests that share an identical prefix. If it is zero across them, a silent invalidator is at work, meaning some part of the prefix, such as a timestamp, changes and breaks the match. In the TypeScript SDK, after a repeated `client.messages.create` call:

```typescript
if (response.usage.cache_read_input_tokens === 0) {
  console.log("No cache read: look for a silent invalidator");
}
```